A wedding planning app began as a weekend prototype with loose hashes everywhere. Now its owner is adding static type checks one file at a time and wants to know whether the calls to Claude must all be rewritten at once.

The migration can be gradual, because the Anthropic Ruby SDK accepts three equivalent ways of supplying arguments to `anthropic.messages.create`. Plain hashes work but are not typesafe. `Anthropic::MessageParam` objects are typesafe. A full `Anthropic::MessageCreateParams` object can be splatted with `**`.

```ruby
anthropic = Anthropic::Client.new
model = Anthropic::Model::CLAUDE_OPUS_5_6

# Hash
anthropic.messages.create(max_tokens: 1024, model: model,
  messages: [{role: "user", content: "Hello, Claude"}])

# Typesafe object
anthropic.messages.create(max_tokens: 1024, model: model,
  messages: [Anthropic::MessageParam.new(role: "user", content: "Hello, Claude")])

# Full params class
params = Anthropic::MessageCreateParams.new(max_tokens: 1024, model: model,
  messages: [Anthropic::MessageParam.new(role: "user", content: "Hello, Claude")])
anthropic.messages.create(**params)
```

Older files can keep their hashes until their turn comes.